**`DELETE /v1/user_profiles/{user_profile_id}`: what to do beforehand**

`DELETE /v1/user_profiles/{user_profile_id}` is the Claude API's beta endpoint for deleting a user profile, and it comes with one instruction about sequence. An application should stop sending the profile's ID (the `uprof_...` value) before it makes the delete call, not after. For a description of what happens once a profile has been deleted, Anthropic directs developers to the User profiles guide.